**Opus 5.6, Amazon Bedrock, Rust. `bedrock_mantle` or not?**

Not `bedrock_mantle`. Use the `bedrock` module in `anthropic::platforms`. Claude Opus 5.6 is available on `bedrock-runtime` only, and in the Claude API Rust SDK (beta) models in that group need the `bedrock` module. This is easy to miss if you start from a snippet such as `anthropic::platforms::bedrock_mantle::ClientBuilder::from_env().region("us-east-1").build()?`, which builds a Bedrock client but is the wrong choice for Claude Opus 5.6. The `bedrock` module's setup is shown in the crate's source, following the pattern `src/platforms/<module>/mod.rs`. Begin with its `Client::from_env()` or `ClientBuilder::from_env()` so that the default AWS credentials are found, since `Client::builder()` doesn't look for any.